**Shrinking a large log before Claude reads it**

Going from tens of thousands of tokens to hundreds is the kind of saving available in Claude Code when bulky data is filtered ahead of time. A log of 10,000 lines is an example: searching it for `ERROR` first means that only the lines containing a match are passed along to Claude. The Claude Code feature that performs this preprocessing is a custom hook.